**Q: I heard Claude in Chrome is only for certain top-tier subscribers. Can I get it, and how do I set it up?**

It isn't restricted to a top tier. Claude in Chrome is available to all paid plan users, so any paid Claude plan qualifies.

Setup has two steps: install the Claude in Chrome extension, then sign in with your Claude account. Once you're signed in, you can try a workflow such as cleaning promotional emails out of your Gmail inbox. Pinning the extension to your browser toolbar is also worth doing, since it gives you quick access whenever you want to start a task.